Halfway through a translated chat with a taxi driver, Omar switched over to his maps app to look up the hotel's street name. When he came back to Claude, the conversation had ended, and he assumed that something had crashed.

Leaving the app is one of the ways that live translation ends. In this feature, where Claude translates aloud and on screen for two people sharing a phone, the direct way to finish is to tap the close button. Leaving the Claude app or locking the phone also ends the conversation. Omar can avoid the interruption by looking up addresses before he taps "Start" and keeping the phone unlocked with Claude open until they are done.

Live translation is a beta feature on Pro, Max, and Ultra plans, in Claude for iOS (iPhone only) and Claude for Android.